**Q: Client credentials in MCP: which auth method is preferred?**

Under SEP-1046, the Model Context Protocol (MCP) proposal created on 2025-07-23, the RECOMMENDED option for the OAuth client credentials flow is JWT Assertions as per RFC 7523. This is an asymmetric method, and the proposal recommended it in keeping with the patterns established by OAuth 2.1. Client secrets via HTTP Basic authentication were also allowed, but they were not the recommended choice. One caveat applies: SEP-1046 did not specify how to populate the JWT contents or how to discover the client's JWKS URI for validating it. The proposal is a Final historical record, so verify present requirements in the current MCP specification.